Marek maintains a check that runs before each of Claude's tool calls and keeps edits out of a generated-code folder. One day the check crashed, and a script that Claude was running edited the folder anyway.

His check is a PreToolUse hook, and the script was running in Code Mode, where code makes the tool calls. Claude Code 2.1.329 (November 19, 2026) changed Code Mode so that a PreToolUse hook that errors no longer refuses a script's tool call. This matches how such a hook behaves outside Code Mode.

A hook that must refuse the call when it fails needs this setting:

```
"onFailure": "block"
```

It can be set on a command, HTTP or MCP tool hook. Marek's check is a command hook, so he adds the setting to it, and an error in the hook then blocks the action.